**Our whole team uses PR Steward on GitHub. Can I set rules once for the repo so nobody has to configure it individually?**

Yes. PR Steward, the agent that works on GitHub pull requests by pushing commits for review feedback and attempting to fix failing checks and merge conflicts, can take instructions from a file in the repository. Write your rules in a file at this path:

```text
.claude/skills/steward/SKILL.md
```

Then merge that file to the repository's default branch. It sets how PR Steward behaves for everyone in that repository. The repository file differs from the **Instructions for Steward** setting in **Settings > Code** on claude.ai, which belongs to one person and covers the pull requests that this person opens.